**Q: I only re-added our domain name, but the compliance feed shows a removal right before the add. Did somebody delete it?**

Not necessarily. The Compliance API's `claude_directory_domain_removed` activity (from `GET /v1/compliance/activities`) records that an organization removed a domain name it had added, given in `domain` and separate from the organization's email domains. It is also recorded when an organization adds again a domain name that it did not prove in the time allowed. In that case the name is removed and added anew, so a `claude_directory_domain_added` record for the same name is created just after the removal. If your domain name went unproven past the time allowed, your re-add explains both records.